An observability startup's incident agent calls a tool that dumps application logs, sometimes several megabytes at once. The developer was about to write a wrapper that trims the output. A self-hosted Claude Managed Agents server already has a cap for this.

`mcp.max_result_bytes` (`CMA_MCP__MAX_RESULT_BYTES`) is the most bytes of one MCP tool result that a session keeps. The server drops whatever lies beyond it. The default is `8388608` (8 MiB), and the minimum is `1024`. To keep up to 1 MiB per result:

```yaml
mcp:
  max_result_bytes: 1048576
```

Raising the number doesn't admit larger dumps. Even with a value above the default, the server refuses a response over 8 MiB, so the log tool itself has to keep each response within that size. The setting controls how much of an accepted result the session retains.